For a command-line demo in which viewers read a labeled summary of Claude's reasoning and then a labeled answer, a short Python program on the Claude API is enough. It requests adaptive thinking with `display` set to `"summarized"` and opens the stream with `client.messages.stream`. Claude may skip thinking, which makes `[text]` the first label, and Claude Opus 5.6 sends its summary only once reasoning is done.

```python
client = anthropic.Anthropic()

prompt = (
    "A $120 jacket is 25% off, and I have a $15 coupon. "
    "Sales tax is 8%. Which should the store apply first for "
    "the lowest total, and what do I pay?"
)

with client.messages.stream(
    model="claude-opus-5-6",
    max_tokens=16000,
    thinking={"type": "adaptive", "display": "summarized"},
    messages=[{"role": "user", "content": prompt}],
) as stream:
    for event in stream:
        match event.type:
            case "content_block_start":
                print(f"\n[{event.content_block.type}]")
            case "content_block_delta":
                delta = event.delta
                match delta.type:
                    case "thinking_delta":
                        print(delta.thinking, end="", flush=True)
                    case "text_delta":
                        print(delta.text, end="", flush=True)
```